The Primary Owner role of a Claude for Government organization can be granted or removed by a tenant administrator. The administrator clicks the organization's name on the Organizations page to open its admin view and makes the change on that organization's Users page. One exception applies: this ability is not available when the organization manages its own billing account, the credit and seat pool that funds it.